Six hours is the longest range for the finest view of project usage or cost on Claude Platform, and that request can group by at most one project tag. It sets `time_bucket_width` to `1m`. Setting `1h` extends the range to 3 days, still with one tag, and `1d` or no setting allows 31 days and five tags. These Usage and Cost Analytics API limits (beta, `analytics-usage-cost-2026-08-24`) hold when the request groups by project or project tag without another dimension such as `model`. Exceeding them causes a `400` error.